**Q: I sort downtime logs by minutes lost. With claude-for-manufacturing, I assume an outage that hasn't ended yet is kept out of that ranking, since it has no duration. Correct?**

Correct, and the report also tells you so. In the plugin's downtime record contract, a machine that is still down has both `ended_at` and `duration_minutes` set to null. The `daily-production-report` skill degrades for that row in three steps: it lists the stoppage under exceptions as ongoing, it excludes the stoppage from the minutes ranking, and it says that the stoppage was excluded. The duration is null and never zero because a zero would rank an ongoing outage last in a log sorted by minutes, which the contract calls "exactly backwards".